A logistics company runs two products on Claude Platform on AWS: a route-planning assistant and an internal tool that summarizes driver reports. The team wants the extra safeguards on the internal tool alone, and a developer goes looking for a per-request switch or a per-model setting.

Enterprise Frontier Safeguards (EFS), a beta feature, is scoped to the workspace instead. Once it is turned on for a workspace, it covers every request to every model in that workspace. To apply EFS to only part of the traffic, split the traffic across separate workspaces: the report summarizer goes in a workspace with EFS on, and the route planner stays in one without it. The Default Workspace can't use EFS, so traffic that needs the feature has to move out of it into another workspace.